Stage managers at a community theater want three buttons in their rehearsal assistant: rename the script, swap in tonight's revised pages, and extend how long the script stays available because the run added a week. The developer goes looking for an update call.

The Files API on the Claude API has none for these jobs. After upload, a file cannot be modified or renamed, and its expiration is set once at upload and cannot be changed. All three buttons therefore do the same thing: upload a new file with the right content, name and `expires_in_seconds` value, point later Messages requests at the new `file_id`, and delete the old file. In Python, that last step is:

```python
client.files.delete(file_id)
```

Deleted files cannot be recovered, and uploaded files cannot be downloaded, so the app should keep its own copy of each script.